**Profile: Three Places Claude Appears at Cogent**

Cogent, a cybersecurity startup featured in a case study on claude.com, uses Claude in its customer-facing platform and in its own engineering, and it has described further uses that it is working toward.

The first place is the product, where investigation is one of the automated steps. Cogent's platform draws continuously on scanners, logs, asset inventories and threat feeds, assembling environmental context that does not exist ready-made in a customer's environment. An autonomous investigative agent then traces who owns each asset across systems, builds a risk score from threat intelligence and business context, and maps the remediation processes that apply. Security teams can put plain-language questions to Cogent and get clear, explainable findings back. Cogent runs Claude Opus and Haiku models in production, and Head of AI Anirudh Ravula said of its provider evaluation: "Claude consistently performed best on complex, agentic workflows, especially multi-step investigations requiring policy adherence and sustained reasoning across multiple tools."

The second place is Cogent's engineering. Its AI-driven software development lifecycle brings Claude into workflows from specification through implementation and review. According to the case study, this lets smaller teams move faster while keeping to the security standards that enterprise customers require.

The third place is future work. Cogent named two capabilities as next: fully autonomous remediation with minimal intervention, and offensive security simulation. CTO Geng Sng said the company was exploring Claude-powered agents that act as sophisticated attackers, chaining misconfigurations and privilege escalations so that attack paths are uncovered before adversaries find them. Sng's stated goal was fully autonomous systems that bring millions of exploitable issues toward zero.